**Is Claude's text editor tool only good for patching syntax errors? That's the only demo I've seen.**

Syntax errors are one small part of it. The text editor tool lets Claude view and modify files through the Messages API, and four kinds of work are typical:

1. **Debugging:** identifying and fixing bugs, ranging from syntax errors to logic issues.
2. **Refactoring:** targeted edits that improve code structure, readability and performance.
3. **Documentation:** adding docstrings, comments or README files to a code base.
4. **Test creation:** writing unit tests based on Claude's analysis of the implementation.

So a request to document an uncommented module, or to write unit tests for an existing one, fits the tool as well as a missing colon does. Your application still performs each read and edit, because the tool runs in your environment.